If reviewers conclude that a Safety Case from Anthropic shows nothing wrong, the reply says `no_violation` and carries no categories: `policy_categories` is omitted or empty. If they confirm a problem, the reply says `violation` and has to include `policy_categories`. Either value describes the entire case, and one of them must be present. In the beta Safety Cases API, both go in the required field named `determination`.